`api.anthropic.com` must be reachable when Claude Desktop launches on a device managed by the Enterprise Admin Console, where Anthropic hosts the organization's Claude Desktop 3P configuration. If the device can't reach that host at launch, the app can't connect to the inference provider until it downloads the configuration. An app that is already running keeps working if the connection to Anthropic drops.